Learners on a language tutoring app have to explain every morning which grammar topics they struggled with yesterday. Each new session starts blank, and the developer wants Claude to keep its own notes on a learner's progress.

The Anthropic-provided memory tool on the Claude API exists for saving context across sessions. Claude reads from and writes to a `/memories` directory, so notes written during one lesson can be read in a later one.

Memory is a client-side tool. Anthropic defines its name, schema and the way Claude uses it, but the developer's application executes the calls. In particular, the developer implements the storage backend behind `/memories`. For the tutoring app, that means writing the code that stores what Claude writes and returns it when Claude reads.